`entity.data.status` holds the attestation's value, such as `completed`, copied unchanged from `status` on an Anthropic Compliance API `org_security_control_attestation_updated` activity mapped to Open Cybersecurity Schema Framework (OCSF) 1.6.0. The value before the change, `previous_status`, goes to `unmapped.previous_status`. Keep `status` away from `status_id` and from any pass or fail value: an attestation is a person's statement about a control, and no check produced it.

```json
{
  "entity": {
    "data": { "status": "completed" }
  }
}
```